After an upgrade of `ant`, Anthropic's command-line client for the Claude API, a script may stop finding the error message on stdout. Older releases printed the message of a failed request on stdout while sending the method, URL and status to stderr. Newer releases put all four on stderr, so a script has to read the message from there. The release at which the message moved from stdout to stderr is `ant` 2.17.0.